When a question about the Zoom Android Meeting SDK involves "Invalid signature", there is a specific file to consult. The Android Meeting SDK reference in the Zoom plugin, a Claude plugin for planning, building and debugging Zoom integrations in Anthropic's knowledge-work-plugins repository, routes such questions to a separate document, and the name of that document is `signature-playbook.md`.